No test edit stays in a Keycloak realm that serves a self-hosted Claude Managed Agents deployment. Say the administrator swaps the `jwt-claim-enforcer` claim name for `platform_test` and has the test agent call a tool. The next moves are to put the original name back and to confirm that an identical call succeeds. All four configuration changes used to test the realm's handling of workload authorization grants follow this pattern, and a working call is required after every undo.